A long case-bash that collapses as soon as someone spots the invariant is the classic example of proof machinery that was useful only during the search. In Anthropic's math-olympiad skill, the subagent that presents a verified proof already holds the key step, so it is asked whether a 3-line argument now exists and whether the apparatus used to find the step can be thrown away. The skill's Presentation Pass Prompt names this check "Hindsight shortcuts".